**Q: Cleanup ticket: strip unneeded beta headers from our Claude API client. We use code execution, web search, tool use examples and fine-grained tool streaming. Which can go?**

All four. As of February 17, 2026, the code execution tool, the web search tool, and tool use examples needed no beta header on the Claude API. The web fetch tool and the memory tool were in the same group, in case your client picks those up later.

Fine-grained tool streaming was freed slightly earlier. Its beta header requirement ended on February 5, 2026, for every model and every platform.